Can a law firm draft, research, review contracts, or prepare for litigation with an AI tool and still keep privilege and client confidentiality intact? For Claude, Anthropic thinks the answer is yes, on two conditions: the deployment is configured correctly, and the lawyers follow the right practices. Jurisdiction, clients, and the matters at hand determine what is right for any particular practice. Anthropic labels this answer as its own view, current as of June 2026, and states that it is not legal advice.